An engineer at an auction house is building a live bidding page. The video element for the auctioneer gets created, yet bidders see only a black box or nothing at all.

Her page uses the Zoom Video SDK for web. For this symptom, the Video SDK web troubleshooting guide in the partner-built Zoom plugin for Claude (anthropics/knowledge-work-plugins) lists three causes:

1. The app is not listening to the `peer-video-state-change` event.
2. The code uses the deprecated `renderVideo()` instead of `attachVideo()`.
3. The element that comes back is never appended to the DOM, the page's tree of elements.

Each cause has a matching fix in the guide. She should call `stream.attachVideo()` in place of `renderVideo()`, append the returned element to a container on the page, and register a handler with `client.on('peer-video-state-change', ...)` that attaches or detaches a participant's video.